The team behind a recipe app keeps pasting the same instructions into every run of its coding helper. They would like to write down the helper's name, model, instructions and tools once.

In Claude Managed Agents (beta), that definition is the agent, a persistent object that sessions refer to by ID. The Go SDK creates it with `client.Beta.Agents.New` and an `anthropic.BetaAgentNewParams` value. The fields differ in shape: `Name` is a plain string, `Model` is a config struct, the `System` prompt is wrapped in `anthropic.String(...)`, and `Tools` is a slice of type `[]anthropic.BetaAgentNewParamsToolUnion`.

```go
agent, err := client.Beta.Agents.New(ctx, anthropic.BetaAgentNewParams{
    Name:   "Coding Assistant",
    Model:  anthropic.BetaManagedAgentsModelConfigParams{ID: "claude-opus-5-6"},
    System: anthropic.String("You are a helpful coding assistant."),
    Tools: []anthropic.BetaAgentNewParamsToolUnion{{
        OfAgentToolset20260401: &anthropic.BetaManagedAgentsAgentToolset20260401Params{
            Configs: []anthropic.BetaManagedAgentsAgentToolConfigParamsUnion{
                {OfWebFetch: &anthropic.BetaManagedAgentsWebFetchToolConfigParams{Enabled: anthropic.Bool(false)}},
                {OfWebSearch: &anthropic.BetaManagedAgentsWebSearchToolConfigParams{Enabled: anthropic.Bool(false)}},
            },
        },
    }},
})
if err != nil {
    panic(err)
}
```